A default spend limit for a seat tier, a group, or a whole Claude Enterprise organization is set in claude.ai settings. An admin script cannot create such a default by posting to the Spend Limits API's set endpoint, because `POST /v1/organizations/spend_limits` takes only `scope.type: "user"`. What that endpoint can write is an override for one named member. The Spend Limits API is offered to Claude Enterprise organizations only, and posting to it takes an Enterprise Admin API key holding the `write:spend_limits` scope.